**New here. Do people need a Claude account to see an artifact I send them?**

The way you share it decides that. To open a Claude artifact shared with them specifically or with your organization, people have to sign in to Claude. One shared with everyone in your organization opens only for people signed in to that organization.

With "Anyone with the link," most artifacts open without a Claude account or sign-in. Docs and sheets are an exception: they open only for people signed in to Claude, who can only view them. Some other artifacts also show part or all of their content only after the visitor signs in. Legacy artifacts, which show "Publish" or "Share & copy link" instead of "Share," follow their own rules.